A university lab manager, Adaeze, is choosing whether her research agent's memory tool calls should go through automatically or wait for someone to confirm them. The agent is a Managed Agents agent on Amazon Bedrock, described in Terraform with the Anthropic provider's `anthropic_beta_bedrock_agent` resource.

That choice is made in `tools.memory_toolset_20261030.default_config.permission_policy`, the default permission policy for the memory tools. It controls whether tool calls are auto-approved or require confirmation. It offers three optional nested attributes: `always_allow`, `always_ask` and `auto`. None of the three has fields of its own, so each is written as an empty object. Adaeze picks `always_ask`:

```terraform
tools = [{
  memory_toolset_20261030 = {
    default_config = {
      permission_policy = { always_ask = {} }
    }
  }
}]
```

Setting it matters because the toolset's default for `permission_policy` is `always_allow`.